Ads Creation & Copy - Automations.app is a plugin listed in the Claude marketplace at claude.com/marketplace/plugins/ads-creation-copy-automations-app. It creates paid ads and writes ad copy. The starting material can be a website URL, an offer, or a brand kit, and the plugin does its work through 12 ad creation skills.